When a Claude Messages API call that asks for a fixed number of thinking tokens starts failing with status 400 on Claude Opus 4.7 (`claude-opus-4-7`), the token budget is the part to look at. Models from Claude 4.7 onward do not support manual extended thinking, the legacy form `thinking: {"type": "enabled", "budget_tokens": N}`. Two edits repair the request. First, replace that object with `thinking: {"type": "adaptive"}`, which lets the model determine when and how much to think. Second, express the desired depth as a level, for example `output_config: {"effort": "medium"}`. The `effort` parameter takes over the steering that the budget did before.